**Which Claude Code plugin handles `.kt` and `.kts` files**

Files ending in `.kt` or `.kts` are covered by a language server plugin that Anthropic maintains for Claude Code. Both extensions appear on the plugin's supported list, and they are the only two on it. Someone working on a project with such files would look in the `claude-plugins-official` GitHub repository for kotlin-lsp, which provides code intelligence, refactoring, and analysis for Kotlin.